`customHeadersHelper` is a setting in Claude Code, Anthropic's agentic coding tool, and it was added in version 2.1.341. The setting names a command, and that command adds HTTP headers to the requests that Claude Code makes to the model. It is meant for gateways that need a short-lived token.